**Putting a price on one plugin**

A finance partner asks Rachel, who administers Claude Code at a media company, how much API spend the new code-review plugin drives. Rachel's first idea is to compare monthly bills from before and after the rollout.

Claude Code's OpenTelemetry cost counter is more direct, once an exporter sends telemetry to her backend. The counter carries `plugin.name` and `marketplace.name`, which are set when the active skill or subagent belongs to a plugin.

Redaction affects plugins that are neither built in nor from official-tier marketplaces. For those, `plugin.name` on the cost counter is `third-party` or the real name by default, and `marketplace.name` is absent. Setting `OTEL_LOG_TOOL_DETAILS=1` on the exporting machines gives the real `plugin.name`, but `marketplace.name` is still absent. Rachel should group that plugin's spend by `plugin.name`.